At two in the morning, the on-call engineer for a sales-demo booking service sees that it cannot obtain fresh credentials for Zoom, while new booking requests keep arriving. He needs a first step and a plan for when that step does not work.

The failure is a token refresh failure, one row in the fallback matrix of "Distributed Meeting Creation and Event Processing with Fallbacks", a reference in the Zoom plugin in the GitHub repository anthropics/knowledge-work-plugins. The matrix pairs each failure with a primary response and a fallback. Here the primary response is to retry the token exchange. The fallback has three parts, written as "Fail fast + alert + pause new create requests". The pause fits the design, since the example create command calls `deps.tokenBroker.getToken()` before it posts each new meeting to the Zoom REST API.